Two dates disagree: the company's docketing software shows one renewal deadline, and the tracker a legal-ops manager has been trying out shows another. Which one wins? The portfolio skill in the ip-legal plugin of Anthropic's claude-for-legal repository answers directly. If you use an IP management system such as Anaqua, CPA Global, Clarivate or Alt Legal, that system's docket is authoritative for your assets. The skill's tracker is meant to organize and surface that system's data, not to replace it. The skill also instructs Claude not to let a user treat its register, the `portfolio.yaml` file, as the system of record unless the IP management system is sync-integrated. The stated concern is that a docketed-but-wrong deadline creates false confidence.